**Knowing exactly what the model sees about a tool**

Sam runs the software for a small print shop. In his earlier agent, tool descriptions were derived from Python type hints, and he had taken to dumping the generated output to check what reached the model. The Claude Agent SDK for Python makes that check unnecessary, because custom tools use explicit schemas rather than type-hint introspection. What the developer writes is what the model sees.

He defines each tool with `@tool`, the counterpart of the OpenAI Agents SDK's `@function_tool`, and declares its schema himself. He then bundles the tools with `create_sdk_mcp_server` into an in-process MCP server, one that runs inside his application. The server reaches the agent through `ClaudeSDKClient`. Below, `policy_server` is such a server with a `check_policy` tool:

```python
options = ClaudeAgentOptions(
    mcp_servers={"expense": policy_server},
    allowed_tools=["mcp__expense__check_policy"],
)
async with ClaudeSDKClient(options=options) as client:
    await client.query("Lunch with Acme, $47")
    messages = [m async for m in client.receive_response()]
```

The trade-off is more boilerplate per tool.